**Workspace or identity: what owns the token on each cloud?**

*We run Claude on several platforms, and I believed a fallback credit token always belongs to a workspace. Our Bedrock account doesn't have any.*

That belief doesn't hold everywhere. Amazon Bedrock, including bedrock-runtime, and Claude Models on Google Cloud (Google managed) have no workspaces, so the token a refusal gives you is bound to your caller identity there. Send the retry with the same credentials as the refused request.

The fallback credit beta is also available on the Claude API, Claude Platform on AWS, Claude Models on Google Cloud (Anthropic managed) and Microsoft Foundry. A token doesn't travel between platforms: redeeming it elsewhere returns `fallback_credit_token: was issued on a different platform`.